Retiring a Claude Managed Agents environment depends on whether sessions still point to it. While any session references the environment, removing it outright is not possible. The option that lets existing sessions carry on, with the environment turned read-only, is archiving, written `client.beta.environments.archive` in the Ruby SDK. Once no session refers to the environment, `client.beta.environments.delete` becomes usable.

```ruby
client.beta.environments.archive(environment.id) # existing sessions keep going
client.beta.environments.delete(environment.id)  # needs zero referencing sessions
```